An engineer evaluating Anthropic's oncall-kit GitHub repository (`anthropics/oncall-kit`) opens a file that reads like a transcript of a late-night outage and wonders whether it records something that really happened. It does not. The repository includes made-up incident threads as test fixtures under `test-fixtures/corpus/threads/`, and `INC-2041.md` says so in its heading:

```
# INC-2041 — 2026-07-03 (FICTIONAL — test fixture)
```

The file imitates an incident channel thread from start to finish. An `alerts-bot` message at 02:52 reports `deploy-error-rate` firing. A fictional responder, Priya Shah, first suspects a flaky canary, rules that out, and diffs the release against the previous one. She names the root cause as an error spike after release that the canary missed because its sample was too small, rolls back, and resolves the incident at +29m with metrics back to baseline.